Dana is the only IT person at a manufacturing plant. A scan has returned a long list of flaws, she has time to fix just a handful this week, and she wants to know which ones attackers are actually using.

The CISA Known Exploited Vulnerabilities (KEV) catalog answers that question, because it contains vulnerabilities that are confirmed to be under active exploitation. In "Preparing your security program for AI-accelerated offense," Anthropic recommends patching everything on the KEV catalog immediately.

Anthropic sets a further condition for the highest urgency: anything on the KEV list that is reachable from a network should be treated as an emergency. Dana can compare her scan results with the catalog, handle the network-reachable matches as emergencies, and patch the other matches immediately as well.